**Lab: turning a dollar amount into a Managed Agents budget (Python)**

In this lab you write a helper that accepts a price in dollars and returns a valid `budget`, the spend cap for a session in Claude Managed Agents (beta).

Start from the rules for `amount`. It counts US cents, so a $5 cap is `"500"`, $1.25 is `"125"` and 50 cents is `"50"`. It must be a string containing a whole number above zero with no leading zeros, and a decimal form such as `"25.00"` is rejected. The platform uses a string so that float rounding is never applied to the cap, and the helper uses `Decimal` for the same reason.

```python
from decimal import Decimal

def budget_for(dollars: str) -> dict:
    cents = Decimal(dollars) * 100
    if cents <= 0 or cents != cents.to_integral_value():
        raise ValueError("need a positive whole number of cents")
    return {
        "type": "limit",
        "max_list_cost": {"amount": str(int(cents)), "currency": "USD"},
    }

session = client.beta.sessions.create(
    agent=agent.id,
    environment_id=environment.id,
    budget=budget_for("1.25"),
)
print(session.budget.max_list_cost.amount)  # 125
```

Two values are hard-coded because they have no alternatives. The `type` is always `"limit"`, and `currency` is an uppercase ISO-4217 code for which only `USD` is supported.

Check your work: `budget_for("5")` should produce an `amount` of `"500"`, and `budget_for("0")` should raise an error.

Call the helper at creation time. A session that starts without a budget cannot receive one afterward, and the attempt fails with a 400 error. A session that starts with one can have its cap changed or removed whenever you like, which also resumes any work that the budget paused.